# Design note: an ambiguous word in a decomposed query

**Context.** LlamaIndex's `SubQuestionQueryEngine` turns one question over several documents into smaller sub-questions and routes them to per-document tools. The Claude Cookbook's Python notebook on this engine, published March 1, 2024, sets Claude Opus 5.5 (`claude-opus-5-5`) as the LLM and asks "Compare the investments made by Uber and Lyft" over the two companies' 2021 10-K filings. Four sub-questions were generated.

**Grounding.** Every sub-answer in the recorded run ties itself to text retrieved from the relevant filing. The openings include "Based on the context provided" and "Based on the financial information provided in the context". The figures are specific to each company: roughly $5.0 billion invested by Uber in 2021, and for Lyft $3.8 billion in marketable securities purchases plus $0.5 billion in term deposits.

**Interpretation.** Being grounded did not make the answers uniform, because "investments" has more than one sense in a 10-K.

| Company | What the sub-answer treated as investments |
|---|---|
| Uber | Acquisitions, securities, notes receivable, property and equipment |
| Lyft | Marketable securities and term deposits |
| Uber | Incentives, market expansion, research and development, marketing, hiring, new products |
| Lyft | Net cash provided by investing activities of $267.0 million |

The third row is qualitative, whereas the other three are financial.

**Request count.** The log records six `POST https://api.anthropic.com/v1/messages` requests for this query. One precedes the generated sub-questions, four accompany the sub-answers, and a sixth appears once the last sub-answer is in, ahead of the displayed final response.

**Consequence for design.** An application built this way should count on requests beyond those for the sub-answers, and should keep the sub-answers visible so that a reader can see which meaning of a broad term each one used.